**Failed payments and subscription changes handled by an agent**

When a payment fails or a billing issue comes up in a Paddle account, an agent can investigate the failure and resolve the issue. When a subscription has to be upgraded, downgraded, paused, or canceled, the agent can process that change as well. These claims come from the Claude marketplace listing for Paddle, and they apply to an agent that is connected to the Paddle MCP server, a hosted Model Context Protocol server.